**The Anthropic account team's role in enabling ZDR**

Zero data retention (ZDR, the Legacy ZDR arrangement) is turned on by the Anthropic account team, one organization at a time. This applies on the Claude API, Claude Platform on AWS and Claude Models on Google Cloud (Anthropic managed). Each newly created organization needs its own enablement, because ZDR does not automatically extend to other organizations under the same account.